**Is the MCP Registry stable enough that I can set up my publishing once and forget about it?**

Not yet. The MCP Registry, where Model Context Protocol servers are published, is currently in preview. Before it reaches general availability, breaking changes may occur, and so may data resets. If you automate publishing, for example with a GitHub Actions workflow that runs `mcp-publisher`, keep in mind that the behavior you depend on today could change during the preview.

When you run into a problem, report it in the registry's GitHub issue tracker at https://github.com/modelcontextprotocol/registry/issues.